**Before I put a task budget on our Messages API agent, what data should I collect? I'd rather not pull a number out of thin air.**

Collect a baseline of what the agent spends today, since the right value depends on how much work your agentic loop currently does. A task budget (beta, header `task-budgets-2026-03-13`) is the token allowance Claude paces itself against over the loop.

Pick a representative sample of tasks and run them with `task_budget` left unset. For each task, add two things together:

1. `usage.output_tokens`, summed over every request in the loop.
2. The tokens of the tool results your client appends between requests.

Record one total per task. Those totals are the measurements you tune the budget from.